An Enterprise organization that would like its own tooling to read, add, or remove the plugins Claude loads in Slack can do so by managing the plugins of a Claude Tag Bundle, the object that supplies Claude with tools in Slack. That capability is part of the Claude Tag API. Organizations other than Claude Enterprise ones can't use it, and it remains a beta feature, identified by the beta header `experimental-claude-tag-2026-10-21`.